On December 11, 2026, Anthropic added a deprecation entry to the Claude changelog under the Desktop surface. The feature it concerned was Dispatch, a part of Claude Cowork, and the entry stated that the retirement covered all users. Anyone looking for the date on which Anthropic's changelog recorded the end of Dispatch will find it there.